Whether members of a Claude organization can pass skills (add-ons that give Claude specialized knowledge and workflows) to colleagues from the start depends on how the organization is configured. In an organization with HIPAA readiness or another regulated configuration, skills start out disabled, and so does sharing them, until an admin turns them on. A Team plan organization, or an Enterprise plan organization that has not set a skills preference, begins with sharing enabled. The setting behind this is the Skill sharing toggle.